Some nonconformance reports (NCRs) may sit in a plant's Microsoft 365 (M365) quality library without appearing on the dashboard that Claude for Manufacturing maintains. The plugin allows a skill to look for these, on the condition that the library can be read during that run, and the lookup is strictly read-only, with nothing written back. Whatever it finds goes on the Quality Register as a separate list titled "In the library, not in this register".